Beatriz, a product manager, keeps typing long paragraphs trying to describe the look of a slide deck her team loves. The mockups come back close but never quite right, and engineers say they ignore how the app is actually built.

Claude Design accepts reference material at any point during a project, and more context produces better output. For a "make it look like this" request, Beatriz can attach the deck itself. Screenshots of existing designs, competitor products, wireframes, images, visual inspiration and documents with a style worth replicating serve the same purpose.

The engineers' complaint has a separate fix. Linking a code repository lets Claude understand the existing components, architecture and styling patterns, which makes prototypes more production-ready from the start. Her project is already under way, but she can add both the deck and the repository now.